Set defaults, monitor, share results back, adjust: those four steps form a routine that Anthropic suggests Claude Enterprise admins repeat every quarter. Anthropic describes it as a simple operating loop and places it among the ways to prove value. Admins learn it in the 45-minute cost-control webinar named "Controlling Cost and Maximizing Value: Guidance for Enterprise Admins".